Adaptive thinking, set in the Claude API with `thinking: {"type": "adaptive"}`, is the mode where Claude determines when and how much to think. It includes interleaved thinking automatically, so Claude can think between tool calls and reason about each tool result. The `interleaved-thinking-2025-05-14` beta header belongs to the other mode, manual extended thinking (`thinking: {"type": "enabled"}` with `budget_tokens`), where it is added to the request to obtain interleaving.